The `enabled` flag in the TRES `setPlatformCollectionStatus` mutation has two meanings in the TRES MCP GraphQL API. `enabled: true` means the platform will be collected in commits, corresponding to FULL. `enabled: false` means the platform is fully skipped, corresponding to SKIP_ALL. In the entries below, Arbitrum would be collected and Polygon skipped:

```graphql
platformCollectionStatuses: [
  { platform: ARBITRUM, enabled: true }
  { platform: POLYGON, enabled: false }
]
```